**How to answer a customer's questions about the EFS verify role**

A customer setting up its own Amazon S3 bucket for Enterprise Frontier Safeguards (EFS) on Claude Platform may ask what "Test setup" can see. The answer lies in the verify role, `anthropic-efs-${RoleDigest}-verify`, which Anthropic uses for "Test setup" and later checks.

**Step 1: Use the right file.** The published CloudFormation template is a review copy that shows the policies of all seven roles (ingest, read, maintenance, media-erasure, verify, transcripts, review). Read it, but have the customer run only the file from the **Connect storage** dialog box.

**Step 2: Go through the configuration reads.** The role can read bucket settings such as location, versioning, lifecycle, encryption, public access block, ownership controls, Object Lock, replication, inventory and the bucket policy. It also has `s3:GetBucketTagging` for tags and `s3:GetIntelligentTieringConfiguration`, and it can list reports under `inventory/`.

**Step 3: Explain the key permissions.** `kms:DescribeKey` is allowed on the bucket's KMS key. `kms:GenerateDataKey` and `kms:Decrypt` work only through S3, as on the transcripts and review roles, because of this condition:

```yaml
Condition:
  StringEquals:
    kms:ViaService: {"Fn::Sub": "s3.${AWS::Region}.${AWS::URLSuffix}"}
```

**Step 4: Show the external ID.** Assuming the role requires an `sts:ExternalId`. With a user profile ID supplied, it is `anthropic-efs:${OrganizationId}:${UserProfileId}`. Without one, it is `anthropic-efs:${OrganizationId}`.

**Step 5: Point to the outputs.** The stack's `VerifyRoleArn` output identifies the role, alongside `IngestRoleArn`, `ReadRoleArn`, `MaintenanceRoleArn`, `MediaErasureRoleArn`, `TranscriptsRoleArn` and `ReviewRoleArn`. It also outputs `BucketName`, `BucketRegion`, `KeyArn` and `TemplateVersion` ("2").